A user on the web fixes the wording of a blocked message but leaves its attached file in place. That file goes out again, because editing a message in claude.ai on the web or in Claude Desktop resends attachments the user hasn't removed. Editing is still the correct move across claude.ai, mobile apps included: change the blocked message or one before it instead of posting a cleaned-up copy underneath. The block in this case is a denial from Inference hooks, where a Claude Enterprise organization's AI security server gives an allow or deny verdict before inference.